Race results at a sailing club need handicap corrections, and the scoring app's developer would like Claude to compute them with a real program instead of working them out in prose. The obstacle is where that program would run. He has no wish to build and maintain an isolated machine for a hobby project.

The code execution tool on the Claude API is the choice when Claude needs to run code in a sandbox that the developer does not want to manage. It is a server-side tool: the code runs in an Anthropic-hosted container, and nothing executes on the client. The container has file and bash sub-tools built in, so Claude can work with files and shell commands there. To use it, the developer declares the tool in `tools`, and Claude handles the rest.